# Configuration review: settings that won't control the Auto mode review

An administrator submitted this plan for Claude Desktop on 3P. The organization has used the `CLAUDE_CODE_AUTO_MODE_SERVER` variable to stop Code sessions from sending session details to the model provider, and the plan tries to keep that arrangement past February 16, 2027.

| Setting | Proposed value |
|---|---|
| `inferenceProvider` | `anthropic` |
| `CLAUDE_CODE_AUTO_MODE_SERVER` | `0` |
| **Server-side Auto mode checks** | adjust during testing |
| **Allow Auto mode** (`autoModeEnabled`) | on |

**Background.** Auto mode has a safety check that reviews Claude's actions and blocks those it judges risky. Sessions request the review from the model provider, here the Claude API, and each such request describes the session with details such as folder paths and a user name. Claude Code's built-in safety check handles the review when the provider doesn't, but it ends for all organizations on February 16, 2027, at 10 AM Pacific Time (18:00 UTC).

**Comment on `CLAUDE_CODE_AUTO_MODE_SERVER`.** The value `0` won't achieve the plan's goal after that time. Sessions will ask the provider for the review even with the variable at `0`, and those requests carry the session details.

**Comment on Server-side Auto mode checks.** Remove this row. The setting has no effect when the Claude API is the provider, and instructions about it are skipped when testing Auto mode checks.

**Comment on `autoModeEnabled`.** This is the row to change. An administrator who relies on the variable for this purpose should turn off **Allow Auto mode** before the built-in check ends.

**Rollout note.** The change removes Auto mode from the Claude tab as well as the Code tab, and it applies once each user quits and reopens Claude Desktop. Add those restarts to the plan.